Yesterday Ingrid froze Claude Desktop updates across her biotech startup, yet today two laptops show a newer version than the one she prepared the Linux SSH hosts for. The fleet mixes Linux devices that update from apt with Windows devices on the Microsoft Store package.

Setting `disableAutoUpdates` to `true` needs three follow-up steps when hosts carry a preinstalled remote server and Claude Code:

* Each user restarts Claude Desktop once after the hold arrives, because an update that is already downloaded can still install. Ingrid prepares the hosts for the version that runs after that restart.
* On Linux devices, she also holds updates from apt.
* For the Microsoft Store package, she holds updates in the Store.

The version matters because a device that updates before a host has programs that its release accepts can't connect to that host or reach work already running there.